**The `reuse` key and earlier approvals**

In a Claude Approvals policy file (`.claude/approvals.yml`), the `reuse` key keeps some earlier approvals counting after a new push changes the pull request. It matters when the diff's text differs from the version that was approved, because earlier approvals can stop counting in that case. When the diff's text still matches the approved version, an earlier approval can count anyway, provided GitHub hasn't dismissed it.